**Adaptive thinking on Claude Opus 5**

Adaptive thinking is how Claude Opus 5 handles extended thinking, the feature that lets Claude reason step by step before answering. It is on by default for this model. Developers do not pick a token budget for the reasoning, because Claude Opus 5 decides dynamically when to think and how much thinking a request calls for. To influence the amount, developers set the `effort` parameter inside `output_config`.